About 10 hours of slides, commentary and validation per forecast cycle shrank to under 30 minutes, one customer said of its FP&A team after automating that work in Claude. Product managers at Datadog, by that company's account, get from an idea to a feature brief, PRD and testable prototype much faster with Claude. On the legal side, Accenture stated that "Claude is helping us transform the way our legal teams work." All three statements are customer quotes in Anthropic's announcement of Claude Sheets, Claude Whiteboards and upgraded interactive connectors.